How many of the billed output tokens did Claude use to reason? A Claude API response answers with a count nested inside its usage data. Code that streams has to wait for it, since no event before the last `message_delta` includes the object that holds the count. In the usage below, reasoning took 163 tokens out of an output total of 505:

```json
"usage": {"input_tokens": 64, "output_tokens": 505, "output_tokens_details": {"thinking_tokens": 163}}
```

The full path of that count is `usage.output_tokens_details.thinking_tokens`.